**Q: So I've got a little script pulling RBAC groups from our Claude Enterprise tenant, and I honestly can't tell how it's supposed to know when it has everything. What in the response tells me to keep going?**

Two fields in the response of `GET /v1/organizations/rbac_groups`, the Claude API's List RBAC Groups endpoint, handle that. `has_more` is a boolean indicating whether more results exist in the page direction you requested. `next_page` is a token, either a string or null, that you pass as the `page` query parameter on the next request.

Your loop should continue while `has_more` is `true`, sending `next_page` as `page` each time. Base the decision on `has_more`, since Anthropic's sample response pairs `"has_more": false` with a non-null `next_page`. This API is for Claude Enterprise organizations only.